`server_tool_use` and `mcp_tool_use` blocks in a refused Claude response show that server tools have run. In recovery code for the fallback credit beta (`fallback-credit-2026-07-01`), their presence means skipping the retry that has no credit token, because it would run the tools again. The error then reaches your code, which can show the cost or ask first. In the Python SDK, with `attempts` as a list of (messages, token) pairs:

```python
types = {block.type for block in response.content}
if types.isdisjoint({"server_tool_use", "mcp_tool_use"}):
    attempts.append((messages, None))
```